**Files API methods in the Claude Skills Cookbook**

The Claude Skills Cookbook (skills/README.md in anthropics/claude-cookbooks) shows four methods on `client.files`. `download` returns binary file content, `retrieve_metadata` returns information about a file, `list` lists all files, and `delete` removes one. All but `list` take a `file_id`. The entries from `list` are found in `files.data` and expose `filename` and `created_at`.

```python
content = client.files.download(file_id="file_abc123...")

info = client.files.retrieve_metadata(file_id="file_abc123...")

files = client.files.list()
for file in files.data:
    print(f"{file.filename} - {file.created_at}")

client.files.delete(file_id="file_abc123...")
```